`--token-version` is the `setup` service argument that drives tunnel token rotation in a Docker Compose deployment of Claude Platform MCP tunnels (research preview) with programmatic access. Increment it in `docker-compose.yaml`, export the Workload Identity Federation identifiers and a newly minted OIDC JWT, then re-run setup, reload the token and restart cloudflared:

```bash
export ANTHROPIC_FEDERATION_RULE_ID=fdrl_...
export ANTHROPIC_ORGANIZATION_ID=00000000-0000-0000-0000-000000000000
export ANTHROPIC_IDENTITY_TOKEN=...

docker compose run --rm setup

export TUNNEL_TOKEN=$(sudo cat data/tunnel-token)
docker compose up -d cloudflared
```